A continuous-improvement lead notices a defect case that has sat open for weeks with no deadline entered. She cannot tell whether the dashboard counts it as late.

The Quality Register, the live dashboard of nonconformance reports in the Claude for Manufacturing plugin, defines the term precisely. "Overdue" means a due date before today on a row that is not closed. Both parts must hold: a closed row is not overdue whatever its date, and a row due today is not yet overdue. A row with no due date is labelled *no due date*, and it counts as neither overdue nor on time. Her weeks-old case therefore stays out of the overdue count in the header, and it is not shown as on schedule either. Its age in days still appears in the open items table.